**`mcp__converter__convert_units` in the Claude Agent SDK**

`mcp__converter__convert_units` is the string that identifies the custom tool `convert_units` on an in-process MCP server registered as `converter`. Listing it among the allowed tools pre-approves that tool. The option is spelled `allowed_tools` in the Python SDK and `allowedTools` in the TypeScript SDK, while the string itself is the same in both.

```python
ClaudeAgentOptions(
    mcp_servers={"converter": converter_server},
    allowed_tools=["mcp__converter__convert_units"],
)
```

```typescript
options: {
  mcpServers: { converter: converterServer },
  allowedTools: ["mcp__converter__convert_units"]
}
```